Early-stage private equity deals used to wait until later stages before they received deep analysis. Anthropic's case study on Crunched reported that private equity teams applied full analytical rigor to these deals at the early stage when using Crunched, an AI Excel analyst that was running on Claude Opus 4.5. The case study offered this as one example of analysis that had previously been cost-prohibitive.